Two .xlsx files and a written summary are the expected result of a valuation run. One workbook shows the trading multiples of comparable companies. The other is the DCF (discounted cash flow) model, with Bear, Base and Bull scenarios, sensitivity tables (WACC against terminal growth, among others) and the implied upside or downside. The summary covers valuation drivers, the role comps played, and risks and sensitivities worth watching. Step 5, Deliver Output, of the DCF command in Anthropic's financial-analysis plugin (anthropics/financial-services) specifies this set.